A technical writer named Henrik asks Claude Code to rewrite a long installation guide. The attempt is blocked by an error that includes the words `in one call, so a Write could lose`. Henrik's instinct is to copy the guide somewhere else and paste revised passages in by hand.

Claude Code gives him two direct ways past this message, both using its file tools. He can ask Claude to read the whole file in one call to the Read tool. Alternatively, he can ask Claude to use the Edit tool in place of Write.

For his full rewrite, Henrik says, "Read the entire guide in a single Read call first, then rewrite it." Had he wanted only a few paragraphs changed, he could have said, "Use Edit for this." Either request is a valid fix for the error.